**Editing a memory store with a `gcloud` access token**

The command `gcloud auth application-default print-access-token` supplies the token for the `Authorization` header when a developer changes a memory store (a container for agent memories) through `claude.googleapis.com`. Project and workspace are given in the URL path, ahead of `/invoke/v1/memory_stores/`. This POST sets one metadata key:

```bash
curl https://claude.googleapis.com/v1/projects/$ANTHROPIC_GOOGLE_CLOUD_PROJECT/locations/global/workspaces/$ANTHROPIC_GOOGLE_CLOUD_WORKSPACE_ID/invoke/v1/memory_stores/$MEMORY_STORE_ID \
    -H "Authorization: Bearer $(gcloud auth application-default print-access-token)" \
    -H 'Content-Type: application/json' \
    -H 'anthropic-version: 2026-10-21' \
    -H 'anthropic-beta: agent-memory-2026-07-22' \
    -d '{"metadata": {"team": "search"}}'
```

That request is how the Claude API's beta Update a Memory Store endpoint is called on Google Cloud (Anthropic managed).